An app may confirm that a customer is linked and still need to cope with a `403` code or one of the two `402` billing errors on its next call. Handling for those responses belongs on every request that bills a linked customer under the Claude Platform OAuth beta, with no exception for profiles checked moments earlier. The reason lies in what the status means: `connected`, in the `connection_status.type` field of a user profile, doesn't guarantee that the customer gets billed for a request.